**Post-incident review: a tutoring app that discarded good responses**

*Background.* A hypothetical math tutoring app shows students a summary of Claude's thinking above each answer. Its Python backend calls the Claude API like this:

```python
client = anthropic.Anthropic()

with client.messages.stream(
    model="claude-opus-5-6",
    max_tokens=16000,
    thinking={"type": "adaptive", "display": "summarized"},
    messages=[{"role": "user", "content": prompt}],
) as stream:
    ...
```

*What happened.* Students saw error screens for requests that had succeeded. The request was valid, and all three causes were assumptions in the app's own stream handling.

*Cause 1: a required thinking block.* The handler raised an error when the first block was text. Setting `display` to `"summarized"` doesn't guarantee a thinking block. Claude can skip thinking, and the stream then opens with text.

*Cause 2: an early first-content deadline.* The app gave up when no summary appeared quickly. Claude Opus 5.6 sends its summary after the reasoning ends, as does Claude Sonnet 5.6, so a pause before the summary is normal on these two models.

*Cause 3: gaps treated as failures.* A watchdog aborted streams that went quiet between chunks. Thinking can arrive in large pieces separated by pauses.

*Fixes.* The handler now accepts either block type first and hides the summary area when there is no thinking block. The deadline and the watchdog no longer treat a pause in thinking output as proof of failure.